**Q: I'm new to quoting work. Why does the claude-for-manufacturing plugin bother with a fixed intake form? Don't customers send requests in a fairly standard way?**

They don't, and the contract exists for that reason. An RFQ (request for quote) arrives in no standard format. One customer sends a PDF drawing package with "can you do this?" in the email body. Another sends a spreadsheet of 40 line items and no drawings. Others send a portal export with an unfamiliar field order, a phone photo of a marked-up print, or a forwarded thread where the real requirement is in the fourth message down. The claude-for-manufacturing intake form is the single consistent shape that all of these collapse into. The `customer-inquiry-intake` skill emits it, and `quote-build` consumes it.